A contracts specialist is asked whether the payment terms in a consulting agreement were ever revised. There are four amendments, and she suspects that none of them dealt with payment. She wants a clear answer instead of an empty history. The amendment-history skill in the commercial-legal plugin (Anthropic's claude-for-legal repository) covers this case in Mode 2, which traces one named provision through the base agreement and its amendments. If the provision was never amended after the base agreement, Claude is told to say:

> "This provision has not been modified by any amendment. Original language controls. §[X.X], base agreement, [date]."

The statement confirms that no amendment changed the clause and that the original wording applies. It also cites the section, the base agreement and its date, which tells the specialist where to find the text.